Work that proceeds while its owner is away needs two things: it must survive a closed laptop and it must be able to start on a schedule. Anthropic offers both, with unattended runs at whatever cadence the user sets. For big projects there is also parallel work, in which the project is split into chunks so that research and organizing happen while drafting is under way. These are features of Claude Cowork.